A game studio's IT generalist, Dana, was asked to let Claude look up crash errors from the team's channels. She spent an hour hunting for a server address to plug in, then wondered whether a developer who had already linked tools to their own claude.ai account had solved it for everyone.

Neither path describes the Sentry connector in Claude Tag. This connector calls Sentry's HTTP API. It is not an MCP (Model Context Protocol) server, and it is not a member's personal claude.ai connector.

What Dana needs is a Sentry internal-integration token and the connect form at **Organization settings > Claude Tag > Claude's connectors**. The form takes the token under **Claude's auth token** and has **Allowed websites** preset to `sentry.io`, or your own hostname for self-hosted Sentry. The Sentry plugin from Anthropic's plugin marketplace then tells Claude how to call that API.